**Nobody named the workflow, yet the agent followed it**

In Claude Managed Agents (beta), an agent can apply a packaged domain workflow simply because it matches the current task. That expertise may have been listed on the agent's definition, or it may have come from a GitHub repository mounted on the session; automatic use when relevant applies to both routes. These packages of workflows, context and best practices, which make a specialist out of a general-purpose agent, are called skills, and the agent field that attaches them is `skills`.